**Test plan for a module that injects system messages into Claude API conversations**

*Scope.* The module appends a mid-conversation system message, `{"role": "system", "content": "..."}` in `messages`, when the application has a new operator instruction for Claude.

**Case 1: support comes from configuration.** Given a model ID and a platform, the module decides up front whether to send the entry. The test fails any implementation that sends it first and switches strategy after catching an API error.

**Case 2: the model allowlist is exact.** Expected supported models, by family:
- Claude Opus 4.8, 5, 5.5 and 5.6
- Claude Fable 5, 5.1 and 5.2
- Claude Mythos 5, 5.1 and 5.2
- Claude Sonnet 5.5 and 5.6
- Claude Haiku 5.5

Claude Sonnet 5 must evaluate as unsupported. A listed model on a platform without the feature must also evaluate as unsupported.

**Case 3: empty history.** With no prior messages, the module must not emit the entry, since it cannot be `messages[0]`. The text goes to top-level `system` as the initial prompt.

**Case 4: predecessor.** The module emits the entry when the last message has `role: "user"` or is an `assistant` message ending in server-tool use. After any other assistant message, it does not.

**Case 5: successor.** In every request built, each system entry is either the final element or is directly followed by an `assistant` turn. A fixture with a user message right after the system entry must be rejected by the builder.

**Case 6: Claude Opus 5.6 after tool results.** Claude Opus 5.6 might ignore a system message that follows tool results unless the message names its source. The test asserts that the application's own text opens with a source line, for example "This app received the following while you were working."